Every outbound call from an airline-catering company passes through a gateway that allows only listed methods and paths and strips unknown headers. The network team asks which entries are needed to manage the URLs where Anthropic sends alerts about the organization.

Those URLs are organization webhook endpoints, a beta feature of the Claude API. The Admin API manages them with six requests:

```
GET    /v1/organizations/webhooks
POST   /v1/organizations/webhooks
GET    /v1/organizations/webhooks/{webhook_endpoint_id}
POST   /v1/organizations/webhooks/{webhook_endpoint_id}
DELETE /v1/organizations/webhooks/{webhook_endpoint_id}
POST   /v1/organizations/webhooks/{webhook_endpoint_id}/regenerate_signing_secret
```

In order, they list endpoints, create one, read one, update one, delete one, and replace an endpoint's signing secret. An update uses `POST`, as creation does. The gateway must also let through `anthropic-beta: webhooks-2026-10-07`, because all six requests need that header. Anthropic's SDK and CLI send it automatically, while hand-written HTTP calls have to set it.